**Was the ban on forcing a tool call lifted in Claude Fable 5.2? I hoped it was a 5.1 quirk.**

It's still in place. Forced tool use, meaning a `tool_choice` of `any` or `tool`, returns a 400 on both Claude Fable 5.1 and Claude Fable 5.2. Upgrading from `claude-fable-5-1` to `claude-fable-5-2` won't make those requests succeed.

The restriction arrived with Claude Fable 5.1 as one of its three breaking changes from Claude Fable 5. The other two were thinking blocks becoming bound to the model that produced them, and edits to earlier turns invalidating thinking blocks. Claude Fable 5.2 kept Claude Fable 5.1's API surface, the forced `tool_choice` error included. Any code written for Claude Fable 5 that forces a tool has to drop that setting before it targets either newer model.